**I have a file ID from the Files API. Where does it go?**

*Upload succeeded and I got an object back. Now I'm staring at `client.beta.sessions.create()` for Claude Managed Agents with no idea which field takes it. TypeScript.*

It goes in the `resources` array, as an entry of type `"file"`. The `id` on the upload result is the value for `file_id`, which is why the upload has to happen before the session is created. You can add a `mount_path` to the entry, but it is optional.

```ts
const file = await client.beta.files.upload({
  file: fs.createReadStream("data.csv"),
});

const session = await client.beta.sessions.create({
  agent: agent.id,
  environment_id: envId,
  resources: [{ type: "file", file_id: file.id }],
});
```

Session resources are resolved at creation, so a bad `file_id` surfaces on this call instead of mid-run.